**Pre-submission checklist for Claude Tag Bundle repository entries**

Run each entry through these questions before you add it to a Bundle with the Claude Tag API (beta, `experimental-claude-tag-2026-10-21`, Claude Enterprise organizations only). A Bundle has a write access list and a read-only list.

**Is the owner a connected GitHub organization?** On github.com, Claude's GitHub App must be installed in the organization, and the organization must be connected in claude.ai. On a GitHub Enterprise host that's set up in claude.ai, the organization must have that host's GitHub App installed. A personal account fails this test, as does an organization whose installation is suspended.

**Does the App reach the repository?** Its reach is what the installation covers, on either kind of host.

**Does the list take the form?** The examples below assume that `northwind` is a connected organization:

| Entry | List | Verdict |
| --- | --- | --- |
| `northwind/site` | Read-only | Valid. `owner/repo` is the only form that both lists take. |
| `northwind/site` | Write access | Valid. |
| `northwind/*` | Read-only | Wrong list. `owner/*` is for write access only. |
| `git.example.com/northwind/site` | Read-only | Wrong list. `host/owner/repo` is for write access only. |
| `git.example.com/northwind/*` | Write access | Valid form for a GitHub Enterprise host. |
| `github.com/northwind/site` | Write access | Wrong form. `host` is never `github.com`, so write `northwind/site`. |

**Is a wildcard wider than intended?** `northwind/*` names all repositories that the App reaches in the organization, and it extends to any that the App reaches there later.